A marketing analyst already has the exact wording for a workday competitor check and knows it should skip weekends. She wants to fill in a form instead of talking it through with Claude.

Manual setup of a scheduled task in Claude Cowork, on any paid plan, gives her that form. She clicks "Scheduled" in the left sidebar, then "New task" in the upper right, then "Set up manually." The **Create scheduled task** modal asks for:

- the task name
- the prompt describing what the task does
- the approval mode
- the frequency: hourly, daily, weekly, on weekdays, or manually
- a model (optional)
- a folder for Claude to work in (optional)

She chooses "on weekdays" and clicks "Save." Picking a folder would limit runs to times when her computer is awake and Claude Desktop is open.